Suppose an application offers a menu of every current Claude Sonnet option. The menu needs four entries, one from version 4 and three from version 5, and each entry can show the same limits: 1M tokens of context and 128K tokens of max output. The model IDs behind the entries are the Claude API aliases `claude-sonnet-4-6` for Claude Sonnet 4.6, `claude-sonnet-5` for Claude Sonnet 5, `claude-sonnet-5-5` for Claude Sonnet 5.5 and `claude-sonnet-5-6` for Claude Sonnet 5.6. All four are Active.